**Need the exact model IDs that support fallback credit. Building an allowlist for our router.**

Fallback credit is the Claude Platform beta (header `fallback-credit-2026-07-01`) that bills a retry of a refused request on another model at cache read prices when the retry carries the refusal's credit token. Its list of supported models has ten IDs across four families:

- Fable: `claude-fable-5-2`, `claude-fable-5-1`, `claude-fable-5`
- Mythos: `claude-mythos-5-2`, `claude-mythos-5-1`
- Opus: `claude-opus-5-6`, `claude-opus-5-5`, `claude-opus-5`
- Sonnet: `claude-sonnet-5-6`, `claude-sonnet-5-5`

Copy the IDs one by one instead of generating them from a pattern, because the version numbers aren't the same in each family. Fable and Opus have three entries apiece, while Mythos and Sonnet have two.